**Think with one model, build with another**

Hannah spent half an hour with Opus in Claude Code working out how to restructure her game's save system. The remaining steps are now clear and well scoped. She would like a cheaper model for them, and has started copying the plan into a text file so that she can paste it into a new session.

She can skip the copying. Claude Code lets her change models in the middle of a session, and the conversation stays intact. She runs:

```
/model
```

and picks Sonnet, then carries on in the same conversation with the plan still there. Planning with Opus and executing with Sonnet is a common pattern. It spends Opus's deeper reasoning on the decisions, while the follow-through runs on a model that costs several times less per turn.